The Anthropic SDK doesn't send `oauth_app_id` on `GET /v1/user_profiles/{id}`. For that reason, Anthropic's sample for checking a linked customer in Claude Platform OAuth (beta) uses cURL over plain HTTP. It sets three headers: the bearer token of the operator service account, API version `2026-10-21`, and the beta header. Define `ANTHROPIC_AUTH_TOKEN` only where cURL runs, since the SDK and CLI would use it in place of Workload Identity Federation.

```bash
curl "https://api.anthropic.com/v1/user_profiles/uprof_01HV9Z?oauth_app_id=clid_01ABcDeFgHiJkLmNoPqRsTuV" \
  -H "authorization: Bearer $ANTHROPIC_AUTH_TOKEN" \
  -H "anthropic-version: 2026-10-21" \
  -H "anthropic-beta: user-profiles-search-2026-08-30"
```